`environment.json` and `memory_store.json` are JSON schemas that YAML files for `ant apply` (`ant` CLI 1.30.0 or later) can point to. The pointer is a comment on the file's first line. A Claude API environment file begins like this:

```yaml
# yaml-language-server: $schema=https://platform.claude.com/schemas/ant/beta/environment.json
name: review-env
```

A memory store file uses the same comment with `https://platform.claude.com/schemas/ant/beta/memory_store.json` as the URL.